On Monday morning a finance controller wants to know which bills got held up and for what reason, and she needs to see where each answer comes from in the paperwork. Her team has already built a Kolena Agent, a document review workflow codified through the Kolena connector for Claude.

Kolena's listing in the Claude marketplace says a user can then ask things like "which invoices weren't approved last week, and why," and receive the answer the workflow exists to produce. The listing names three kinds of result: the exceptions to chase, the renewal dates, and the figures that feed the user's model. Each one, according to the listing, is traced to the page it came from. For the controller, the unapproved invoices are the exceptions to chase.